**Calls handled by the Claude refusal fallback middleware**

The client-side refusal fallback middleware (beta), which retries refused requests from a fallback list, acts on one kind of call: Create a Message made through the SDK's beta namespace. Streaming and non-streaming calls are both handled. All other calls pass through untouched. Two PHP clients have no beta namespace, the one for Amazon Bedrock (`bedrock-mantle`) and the one for Microsoft Foundry. With either of those, you write the retry logic yourself.